A free-to-play mobile game receives a flood of player tickets, many with long device logs pasted in. The developer wants to send Claude as little text as possible per ticket, but worries that trimming will send players to the wrong team.

Prompt efficiency is the success criterion that fits. It assesses how well Claude routes with minimal context, and it applies in situations where minimizing token count is crucial, as it is for this studio.

To measure it, the developer runs test tickets with varying amounts of context. One run might include the full message and logs, another only the message, and a third only the title and a short description. Routing accuracy, the share correctly assigned on the first try, is recorded for each. The benchmark is at least 90 percent accuracy when Claude gets just the ticket title and a brief description.